The Web Inspector UI, the CLI Inspector and the TUI Inspector are the three front-ends in scope for the Model Context Protocol (MCP) Inspector V2 Working Group, all in the `modelcontextprotocol/inspector` repository. The Web Inspector UI is browser-based and built on Mantine and TypeScript. The CLI Inspector is a command-line interface, and the TUI Inspector is a terminal UI. Both the CLI and the TUI share Inspector Core, the shared-code architecture of Inspector V2.